**Why an agent is told to check its memory directory first**

Saved notes help a new session only if the agent looks at them before starting work. On the Claude API, that check is set up by an instruction to view the memory directory ahead of any other action. The instruction does not come from the developer's own prompt. It is part of a system prompt that the API adds automatically when the memory tool, `memory_20250818`, is in use.